**When Binder Gauntlet looks for charge patches, it gives histidine a full +1 like lysine and arginine, doesn't it?**

It doesn't. The developability reference of Anthropic's Binder Gauntlet skill assigns +1 to K and R, only +0.1 to H, and −1 to D and E. These charges go on exposed side chains, defined as relative solvent-accessible surface area (SASA) above 25%. The exposed charged atoms are then clustered by distance, with single-linkage at 6–8 Å given as an example method. The result is two patches, the largest positive and the largest negative, and each is reported as a residue count and as a solvent-exposed area in Å².